At a greenhouse business, Claude has tools for changing watering schedules and vent settings. When a response proposes three adjustments and one looks wrong, the developer would like her screening server to veto only that one, and she assumes this needs a special reply format.

Inference hooks (Claude Enterprise organizations only) use no separate format. A tool call frame, the request Anthropic sends about tool calls, takes the same HTTP 200 JSON verdict as a prompt, and every verdict rule applies unchanged. The decision covers the calls together: `allow` lets them run and the response continues, while `deny` stops all of them.

```json
{
  "action": "deny",
  "deny_reason": "Vent changes are paused during the repair."
}
```

A deny ends the response with the same error as a denied prompt, `deny_reason` included. Text delivered before the first tool call is not taken back.